# Glossary: fields of `plugin_marketplace_validation_report`

The Plugins API for Claude Enterprise organizations can check plugin marketplace content before it is connected. Its two validators, `validate_repository` (a public GitHub repository) and `validate_archive` (an uploaded `.zip`), both return an object whose `type` is `plugin_marketplace_validation_report`, with the same eight fields.

**`valid`** is `true` when `marketplace.json` is well-formed and `plugin_errors` has no entries.

**`ref`** names the branch that was read. It is `null` in three cases: the request gave a commit SHA, the content was an archive, or no branch was named and the default branch was read. The request field of the same name on `validate_repository` is optional and takes a branch name or a full 40-character commit SHA. Left out or set to `null`, it falls back to the branch a synchronization would read, usually the default branch. The other request field, `repository_url`, is required and must be the `https://` URL of a public github.com repository.

**`commit_sha`** identifies the commit validated. For an archive downloaded from a Git host, it comes from the ZIP comment field if the host wrote a commit there, and it is not verified. Such downloads wrap their contents in one folder, which is accepted, as are contents at the root. The archive may be at most 32 MB and may use only DEFLATE or STORE compression.

**`total_plugin_count`** counts the plugins `marketplace.json` declares.

**`manifest_error`, `manifest_error_code`** are filled in when nothing could be validated: the content was unreadable, or `marketplace.json` was missing, malformed or over a limit.

**`plugin_errors`** holds one `{name, error, error_code}` per plugin that a synchronization would skip. A top-level `bin/` directory produces `marketplace_sync_bin_directory_not_allowed`.

**`plugin_warnings`** lists plugins with warnings, which never turn `valid` to `false`. Unrecognized top-level keys in `plugin.json` produce `marketplace_sync_plugin_unrecognized_keys`.